**Six frontend problems in Anthropic's sample review command**

When the code under review is frontend code, a Claude Code performance prompt can point Claude at six faults: expensive operations with no debouncing or throttling, long lists missing virtualization, excessive DOM manipulations or reflows, unoptimized images or assets, missing code splitting or lazy loading, and render-blocking JavaScript or CSS. This list sits under "Frontend Performance" in the custom slash command that Anthropic offers as an example in its CLAUDE.md guide, a markdown file named `performance-optimization.md`.